"I described when each plugin is useful, published the change, and nobody sees anything in the terminal," reports the developer who runs a retailer's internal Claude Code plugin marketplace. His entries look fine, and colleagues are working in matching sessions without the plugins installed.

One likely cause is a missing second step. Plugin relevance suggestions in Claude Code depend on two roles. The marketplace operator, which is his role, writes a `relevance` entry for each plugin in `marketplace.json`, listing the session signals that should trigger a suggestion. An administrator then allowlists the marketplace in managed settings.

In the terminal, users get no suggestions from a marketplace until it has been allowlisted, however well the signals match. His next move is to ask the organization's Claude Code administrator whether the marketplace is on the allowlist in managed settings, and to request that it be added if it is not.